# Case study: one denied paragraph, three Claude apps

Priya works at a Claude Enterprise organization whose AI security server, connected through Inference hooks, evaluates the whole transcript of each governed request and allows or denies it.

**On her phone.** She pastes a paragraph into the Claude mobile app and is denied. Her instinct is to send a trimmed copy as a new message, but each request carries the entire conversation, so the denied paragraph would go out again and be denied again. She edits the denied message instead. Editing an earlier message or opening a new chat are the other options in claude.ai, Claude Desktop and the mobile apps.

**In Claude Desktop.** She attaches the file that the paragraph came from and is denied there too. Changing apps gains nothing, since one hook governs all of the organization's Claude products, among them claude.ai, Cowork, Claude Code, Claude for Microsoft 365, Claude Tag and Claude in Chrome, on the web, in desktop or mobile apps, in the CLI or in Slack. Only file checks (beta) reach less far, missing some uploads and some ways that content gets to Claude. When she edits the message, she removes the attachment, because on the web and in Claude Desktop an edit resends attachments otherwise.

**In Cowork.** A task with the same file attached is denied. **Restart from here** would resend the whole message unchanged. Editing suits a denied message that is her latest, but the edit resends attached files. The content sits in a file, so she selects **New task**, the same choice she would make for content in an earlier message.